**Adding to the default system prompt or setting a custom one**

When a GitHub Actions workflow should add an instruction to Claude Code's default system prompt, the extra text is appended through a flag in `claude_args`:

```yaml
uses: anthropics/claude-code-base-action@beta
with:
  prompt: "Create a database schema"
  claude_args: |
    --append-system-prompt "After writing code, be sure to code review yourself."
    --allowedTools "Bash(git:*),Read,Glob,Grep"
  anthropic_api_key: ${{ secrets.ANTHROPIC_API_KEY }}
```

A workflow that wants a custom system prompt uses a different flag in the same input. In the Claude Code Base Action, appending is done with `--append-system-prompt "..."` and a custom prompt is set with `--system-prompt "..."`.